**Worked example: matching a buyer's task to the AWS Marketplace plugin for Claude**

Suppose an engineer needs a technology solution and wants to look through AWS Marketplace from inside Claude. The plugin's listing in the Claude marketplace says that the AWS Marketplace MCP helps with finding a solution among over 30K software, data and services offerings, comparing alternatives, and requesting private offers from sellers. The steps below pair stages of that task with the tools whose names match them. The pairing is read from the names alone.

*Finding candidates.* Three tools carry the word solution: `search_aws_marketplace_solutions`, `get_aws_marketplace_solution` and `get_aws_marketplace_related_solutions`. The plugin also has `ask_aws_marketplace`, whose name points to a question instead of a search.

*Weighing them.* Three tools are named for reports. `get_aws_marketplace_recommendations_report` concerns recommendations, `get_aws_marketplace_comparisons_report` lines up with the listing's mention of comparing alternatives, and `get_aws_marketplace_evaluation_report` concerns evaluation.

*Deciding what to do next.* According to the listing, the engineer gets contextual suggestions, relevant insights and next-best-action suggestions while exploring the AWS Marketplace catalog, and all of this happens within Claude.

*Approaching a seller.* Requesting a private offer from a seller is one of the listed capabilities, although no tool name contains the word offer.

*Clearing up.* The name `delete_aws_marketplace_conversation` refers to deleting a conversation.